A recipe site sends thousands of recipes to Claude in one bulk job to get short introductions. After the import, the lasagna page describes a lemon tart. The developer's Go code had paired the first answer with the first recipe, the second with the second, and so on down the list.

Position is the bug. Results from the Claude Message Batches API arrive in any order, so they have to be matched by custom ID, a label the caller attaches to each request. The Anthropic Go SDK calls this field `CustomID`. It is set on every `anthropic.MessageBatchNewParamsRequest` and comes back on each result:

```go
for stream.Next() {
    result := stream.Current()
    fmt.Println(result.CustomID)
}
```

Here `stream` is the value returned by `client.Messages.Batches.ResultsStreaming`. With a `CustomID` such as `"recipe-4821"`, the importer can look up the right database row whenever that result shows up.